**Getting Claude usage onto the Anthropic bill**

Grace handles vendor accounts at a software company that already pays Anthropic for its use of Claude. Her analysts are adopting Omni Analytics, an AI analytics platform powered by Claude, and she asks whether the Claude usage there can be billed by Anthropic too.

Omni Analytics supports linked billing, a feature in beta. It has one stated condition: Anthropic must bill the customer's Claude Platform organization directly. When that is the case, the customer can link that organization in Omni Analytics, and Anthropic then bills the customer for the Claude usage in Omni Analytics. Grace's first step is to confirm that Anthropic bills her company's Claude Platform organization directly. If it does, she can link that organization in Omni Analytics, and the Claude usage there is billed by Anthropic.